**Using your email in a Claude conversation**

To ask Claude about your email in a particular conversation, you don't repeat the Google sign-in, because the account is connected a single time. What the conversation needs is a switch. The **+** button at the message box's lower left opens a menu where **Gmail** is listed under either **Connectors** or **Plugins**. Turning that entry on makes the Gmail connector available to Claude there.